**Q: My launch tracker is declared in `.mcp.json`, so the product-legal integration check should give it a ✓. Right?**

Not on the declaration alone. When probing integrations, the `cold-start-interview` skill of the `product-legal` plugin (anthropics/claude-for-legal) tells Claude to report ✓ only if an MCP tool call actually succeeded. A connector that is configured but untested gets ⚪ instead, along with a one-line how-to for confirming it.

The skill's wording is: "Never report ✓ based on `.mcp.json` declarations alone". Its reason is that doing so misleads users into thinking something is wired up when it isn't. Your tracker earns its ✓ once a real call to it goes through.